**Getting live Zoom media without a meeting bot**

An application that has to transcribe, analyze, record or run real-time AI on a Zoom meeting can receive the media over a WebSocket, with no meeting bot involved. Audio, video, transcripts, chat and screen share are all reachable this way. The feature is called Zoom RTMS (Realtime Media Streams), and the Zoom plugin for Claude covers it in a use-case page titled "Real-Time Media Streams". That plugin lives under `partner-built/zoom-plugin` in the knowledge-work-plugins repository that Anthropic publishes on GitHub.